A logistics coordinator has delegated most of her weekly shipment report to Claude, with one stubborn gap. The carrier's tracking portal sits behind a login and can't be connected like her email or drive, so she opens it herself and retypes the delivery statuses into a spreadsheet.

Claude in Chrome covers this gap for Claude Cowork, the mode in the Claude desktop app where Claude plans and completes delegated tasks. Connectors link Cowork to the apps where a person's work lives. For web tools that don't have a connector, Cowork works in the browser through Claude in Chrome, which reads and acts on the page itself. That includes dashboards, portals or anything behind a login.

She can therefore include the carrier portal in the task she describes. Claude reads the statuses from the page in her browser and uses them in the report saved to her folder.